**Q: If I run self-hosted Claude Managed Agents, does that mean inference happens on my machines too?**

Hosting the service and answering model requests are separate things. In self-hosted Claude Managed Agents, launched on November 12, 2026, your own infrastructure ran the Managed Agents service and stored three kinds of data: agents, sessions, and session history. Model requests were handled differently. The server you operated still sent them to a model provider, and that provider was Anthropic unless you chose another one.

When you draw the architecture, put the Managed Agents server and its stored agents, sessions, and history on your side, with model requests going from that server to the provider you pick. Access is requested through your Anthropic account team.